When a server sends the Cross-Origin-Opener-Policy and Cross-Origin-Embedder-Policy headers (COOP/COEP), telemetry requests from the Zoom Video SDK for Web can be blocked, and the console then reports a fetch "blocked by CORS policy". According to the Zoom plugin in anthropics/knowledge-work-plugins, the SDK keeps working and the messages can be ignored. This reassurance covers CORS errors for requests to `log-external-gateway.zoom.us`.